Feature-length films are straining a subtitle-translation tool: the running conversation about names, jokes and tone gets very long by the third act. The developer has no special constraints yet and simply wants to know where to begin with having Claude condense the older exchanges.

Anthropic's default recommendation for the Claude API is compaction on demand, wherever it is available. Compaction swaps older turns for a summary that Claude writes on the server, and in the on-demand form the app asks for that summary with a request. The alternative, compaction at a token threshold, leaves the timing to the API. Beta status does not separate them, since both are in beta; compaction on demand is preferred because it covers more of the common use cases. The developer should check its platform support first and note one exclusion: it is not available with message threads.